Choosing the right information to share is what Anthropic identifies as the secret behind an effective prompt. The mechanics are modest by comparison, since the work frequently amounts to putting added information ahead of the request itself when sending a query to a large language model. Changing that query is the simplest form of prompt engineering, as Anthropic explains in its article "Best practices for prompt engineering for 2026."